The old Compose directory is where a Docker Compose restore of self-hosted Claude Managed Agents is carried out once the stack is stopped. First run `docker compose down` in the directory where you last started the stack, which after a failed redeploy is the old one. Then go to the old Compose directory, stay there for the rest of the restore, and start only the database:

```bash
docker compose up -d --wait postgres
```